A UX designer reviewing an agent demo complains that searches, file changes and pending questions all show up as walls of raw text. The assistant-ui quickstart for Claude Managed Agents, in Anthropic's claude-quickstarts repository, shows how to do better, because a session's event log carries more than text.

Each kind of event gets the shape that fits it. An `agent.message` renders as streamed text. A `web_search` result is a structured list of sources, so it renders as source cards. An `edit` is an `old_string`/`new_string` pair, so it renders as a diff. A call to a tool whose permission policy is `always_ask` means the session has stopped and is waiting for a click, and that renders as assistant-ui's approval gate. The README points to this structured mapping as where assistant-ui earns its place.